Some root cause findings, such as failures clustering in one lot, stand whether or not the plant's clocks agree. Telling the user which conclusions hold up and which fall away is, in the view of Claude for Manufacturing's time-alignment reference, of more use than offering a correlation. For that reason the `root-cause-capa` skill has Claude report these clock-independent results when misaligned timestamps rule out correlating.